**Checking which plugin version members have and what differs**

An Owner of a Claude Team or Enterprise organization who wants to know which version of a plugin or skill members are receiving looks for the one labeled **Current**. To see how another version differs from it, the Owner opens that version's menu and picks **Compare with current**. The direct route to this list begins in the Inventory or Plugins table in **Organization settings**: open the menu at the end of the item's row and choose **Version history**.